Cycle 2 of the build in Anthropic's StockPilot workshop centers on F1, the daily low-stock sweep, a slow eval task that takes 5+ minutes. Participants run it and then ask Claude Code to "Count tool calls in the F1 transcript by name". The suggested decision is to drop the data-dump tools so that the agent uses Bash over the CSV files. The same task verifies the change:

```bash
uv run evals --agent starter --task F1
```